**Q: I'm new to this. Once I describe what I want from my notes, does clinical-note-extract go straight to extracting, or do I get to review anything first?**

You review the schema first. The clinical-note-extract skill in Anthropic's anthropics/healthcare repository begins with Step 1, which turns your request into an extraction schema with one entry per variable, each holding a `desc` and optionally `finding` and `check`. The skill tells Claude to echo that schema back as a table and confirm it before proceeding to Step 2, the step that executes against the schema. The table shows you which variables will be extracted before any extraction is run.